**Briefing: host preparation for m5-onboard, by operating system**

The m5-onboard skill (cwc-makers plugin) flashes M5Stack ESP32 boards from Windows, macOS and Linux. Three host matters vary by system: how missing Python gets installed, where the skill looks for the esptool binary as a backstop, and whether a USB driver is needed. Installing Python when it is absent is a job the skill assigns to Claude.

**Windows.** Python comes from winget, and the terminal may need reopening afterward because PATH updates only in new shells.

```
winget install -e --id Python.Python.3.13 --silent --accept-source-agreements --accept-package-agreements
```

The esptool backstop directory is `%APPDATA%\Python\Python3XX\Scripts\`. UART-bridge boards (Basic, Fire, Core2, StickC) need the CH9102 USB-UART driver, which is a manual install because WCH does not publish a winget manifest. The native-USB ESP32-S3 boards (Cardputer, Cardputer-Adv, CoreS3) need no extra driver; they appear as composite USB-CDC devices under Windows' in-box drivers.

**macOS.** Python 3 is usually already present as `/usr/bin/python3`. Otherwise the skill uses `brew install python@3.13`. If Homebrew is also absent, Claude is told to offer it and to install it only when the user confirms. The backstop search covers `~/Library/Python/*/bin/`.

**Linux.** The distro's package manager supplies Python, and sudo may require showing the user a password prompt.

```bash
# Debian/Ubuntu
sudo apt-get update && sudo apt-get install -y python3 python3-pip
# Fedora
sudo dnf install -y python3 python3-pip
# Arch
sudo pacman -S --noconfirm python python-pip
```

Here the backstop directory for esptool is `~/.local/bin/`.